Innovation stalls when people's picture of what AI can do stays fixed at some earlier moment. Teams that avoid this keep returning to their old assumptions, test them again and attempt new things. According to Claude Academy's guidance on AI-fluent organizations, one belief produces that habit, and a leader with room for a single mindset should begin there: "today's AI is the worst you'll ever use."